Both failure markers on a `tool_result` in the Claude Messages API, `status: "failed"` and `is_error: true`, place two requirements on `content`. It must be present and non-empty, saying what failed; otherwise the request returns ``content cannot be empty if `is_error` is true``. It must also hold text only; an image or another non-text block returns ``all content must be type `text` if `is_error` is true``. Each is a 400 error, and each names `is_error` even when the block uses `status`.